Claude Opus 4.7 has a context window of 1M tokens and can generate up to 128K tokens of output. The 128K figure is the limit on the synchronous Messages API; the Message Batches API has a separate, higher beta limit for this model. As input, Claude Opus 4.7 takes text and images, and its output is text.